An error calls for empathetic, helpful wording, while a warning needs to be clear and actionable. A success message may celebrate, provided it does not go over the top, and a neutral message stays informative and concise. This four-way match between situation (error, warning, success, neutral) and tone is how ux-copy, a skill in Anthropic's Design plugin, handles the voice of interface text.